**`capabilities` object**

In the Claude API's beta Models API, `capabilities` maps capability names to support details, each carrying a `supported` boolean. The object itself can be `null`, and keys are always present for all known capabilities. Among them are `batch` for the Batch API, `citations` for citation generation, `image_input` for image content blocks, `pdf_input` for PDF content blocks, and `structured_outputs` for structured output, JSON mode and strict tool schemas.

```json
{
  "capabilities": {
    "batch": { "supported": true },
    "citations": { "supported": true }
  }
}
```